A bakery chain's ordering assistant has Claude Sonnet 5.6 type flour and dairy orders into a supplier's desktop client. Franchise owners host their own copies, and the developer is writing an install guide that must warn about any cloud where the setup lacks support.

Only one warning is needed. The assistant uses the computer use tool, which gives Claude screenshots and control of the mouse and keyboard. With Claude Sonnet 5.6, that tool is available on the Claude API, Claude Models on Google Cloud (Anthropic managed and Google managed), Microsoft Foundry (hosted on Anthropic and hosted on Azure), Amazon Bedrock (bedrock-runtime) and Claude Platform on AWS. Amazon Bedrock is the lone listed platform without it. The guide should separate that offering from Amazon Bedrock (bedrock-runtime), since the names look alike. An owner on Amazon Bedrock can select Claude Sonnet 5.5, which is available there.